`default_config` holds settings that apply to every tool in an `mcp_toolset`, the `tools` entry that configures a remote Model Context Protocol (MCP) server's tools in the Claude Messages API's beta MCP connector. Its companion, `configs`, maps tool names to configuration objects, and whatever one of those objects sets overrides the default for that tool. Neither object is required. Below, all tools defer loading except `search_events`:

```json
{
  "type": "mcp_toolset",
  "mcp_server_name": "google-calendar-mcp",
  "default_config": {
    "defer_loading": true
  },
  "configs": {
    "search_events": {
      "defer_loading": false
    }
  }
}
```